**Q: I assumed every Tres Finance commit downloads a wallet's whole transaction history. Isn't that how it works?**

No, that describes only one of two modes. A Commit, the step that pulls on-chain data into Tres Finance, can run as full data collection or as balances only. Full data collection gathers the full transaction history and current balances. It is slower but produces a complete ledger, which suits first-time or complete onboarding and historical backfill. Balances only gathers just the current asset balances, with no transactions. It is much faster and fits cases where you want an up-to-date snapshot or are preparing for a quick balance validation. The tres-data-collection-commit skill in the TRES Finance plugin for Claude Code asks you which mode you want before it runs.